Semantic versioning (SemVer) is the convention that the Anthropic TypeScript SDK, `@anthropic-ai/sdk`, generally follows for its releases. The policy has three exceptions, in which a backward-incompatible change may arrive in a minor version. The first is a change limited to static types that leaves runtime behavior intact. The second is a change to library internals that are technically public yet neither intended nor documented for outside use. The third is a change that the vast majority of users are not expected to be affected by in practice.